The second-look line belongs in the `system` prompt of a Claude Managed Agents (beta) agent whose dynamic workflow runs can't afford misses: reviews, audits, research, or jobs where the user stresses accuracy or completeness. For contracts it reads:

```text
In a run, use one agent per contract. Then have a second agent review every contract, not only the flagged ones, and look for what the first one missed. Anything that fails review is redone and reviewed again.
```

It costs about one more agent per item, so leave it out when the job should be cheap or fast.